The AWS credentials at a print-shop ordering platform belong to an engineer, while the right to accept Anthropic's terms belongs to an admin in another city. They had planned to share a screen and pass control back and forth.

For zero data retention (ZDR) for end customers on Amazon Bedrock, the AWS CLI (2.42.0 or later) handles this split by producing a link to send. Once the admin is ready, the engineer runs:

```bash
aws iam enable-outbound-web-identity-federation
aws bedrock start-trusted-access-program-account-application \
  --program-identifier anthropic-zdr-platform \
  --region us-east-1
```

The response's `applicationToken` goes into this link:

```text
https://portal.anthropic.com/partner-login/aws#applicationToken=<application token>
```

Send it as a secret; it works for an hour. Include the AWS account ID, the organization to sign in to, and the instructions: within 10 minutes of the Verification Portal opening, sign in, link the account, and accept the terms unless the company already has.